**Migration note: moving a Go Messages request onto the MCP connector (beta)**

A Go service that already calls Claude through `client.Messages.New` changes more than its tool list when it adopts the MCP connector. The connector is the beta Claude API feature that lets Claude use the tools of a remote MCP server, and in the Anthropic Go SDK it is sent through the beta client.

| Non-beta request | MCP connector request |
|---|---|
| `client.Messages.New` | `client.Beta.Messages.New` |
| `anthropic.MessageNewParams` | `anthropic.BetaMessageNewParams` |
| `[]anthropic.ToolUnionParam` | `[]anthropic.BetaToolUnionParam` |
| `[]anthropic.MessageParam` | `[]anthropic.BetaMessageParam` |
| `anthropic.NewUserMessage` | `anthropic.NewBetaUserMessage` |
| `anthropic.NewTextBlock` | `anthropic.NewBetaTextBlock` |

Three additions follow the renames. `Betas` carries the constant `anthropic.AnthropicBetaMCPClient2025_11_20`. `MCPServers` gives the server's URL and a name. `Tools` gains a `BetaMCPToolsetParam` that refers to the same server. The last two are both required in one request, so a migration that adds only the server entry, or only the toolset, is unfinished.

```go
response, err := client.Beta.Messages.New(ctx, anthropic.BetaMessageNewParams{
    Model:     "claude-opus-5-6",
    MaxTokens: 16000,
    Betas:     []anthropic.AnthropicBeta{anthropic.AnthropicBetaMCPClient2025_11_20},
    MCPServers: []anthropic.BetaRequestMCPServerURLDefinitionParam{
        {URL: "https://mcp.example.com/mcp", Name: "my-server"},
    },
    Tools: []anthropic.BetaToolUnionParam{
        {OfMCPToolset: &anthropic.BetaMCPToolsetParam{MCPServerName: "my-server"}},
    },
    Messages: []anthropic.BetaMessageParam{
        anthropic.NewBetaUserMessage(anthropic.NewBetaTextBlock("List my open tickets")),
    },
})
if err != nil {
    log.Fatal(err)
}
```

Requests elsewhere in the service that use only programmatic tool calling or input examples need none of these changes. Those features are the plain fields `AllowedCallers` and `InputExamples` on `anthropic.ToolParam`, and they work without a beta namespace or a header.